An update that lists one MCP server leaves a Claude Managed Agents (beta) agent with exactly that server, however many it had before. The array sent in `mcp_servers` takes the place of the stored array, and `tools` and `skills` follow the same rule; passing null or an empty array removes everything. Resending tools has a further effect on agents and sessions alike: a custom tool submitted without its `permission_policy` falls back to `always_allow`. Verify that tool definitions read and sent back still contain that field.